**Subagent spans under `claude_code.tool.execution`**

The `claude_code.tool.execution` span of an Agent tool call is the parent of a subagent's work in Claude Agent SDK traces. When the agent spawns a subagent through the Agent tool, the subagent's `llm_request` spans (Claude API calls) and `tool` spans (tool invocations) nest under that execution span. The result is that the full delegation chain appears as one trace. Tracing is in beta, and span names may change between releases.